"No silent supplement" is a rule in the `reg-gap-analysis` skill of the AI Governance plugin in Anthropic's claude-for-legal repository. It applies when the configured legal research tool (Westlaw, EUR-Lex, regulator sites or a firm platform) returns few or no results for a regime's text, delegated act or guidance. Claude is to report what was found and stop, without filling the hole from web search or model knowledge unasked. It then offers four options: broaden the query, try a different research tool, search the web with results tagged `[web search — verify]`, or flag as unverified and stop. A lawyer decides whether lower-confidence sources are acceptable.